When an RBAC Group's Claude Code managed settings are deleted, the group also leaves `rbac_group_order`. One request handles both changes, so the deletion of the settings and the removal from the order come from the same call. That call is Delete RBAC Group Claude Code Managed Settings, sent as `DELETE /v1/organizations/claude_code/managed_settings/rbac_groups/{rbac_group_id}`. It is part of the Claude Code Managed Settings API, which is in beta and limited to Claude Enterprise organizations.